**Continuing a VS Code Claude Code session from a phone**

*So I've got a long Claude Code session going in the VS Code extension and I need to step away from my desk. It'd be great to keep it moving from my phone, or from a browser. Is that a thing in VS Code?*

It is. Claude Code 2.1.79 (March 18, 2026) added `/remote-control` to the VS Code extension. The command bridges your session to claude.ai/code, and from there you can continue it in a browser or on a phone. Type `/remote-control` in the session you want to carry over, then pick it up at claude.ai/code. In the same release, VS Code session tabs began receiving AI-generated titles based on your first message.